Lindo AI is a website builder platform for agencies, according to its own listing in the Claude marketplace on claude.com. The listing appears among the marketplace's plugins and sums up the product in two short sentences: "Create websites, pages, and blog posts with AI. Manage clients and credits." An "Add to Claude" link on the listing page offers the Lindo AI extension for use with Claude.